**Before retrying a send from Claude to an app**

A file might already be sitting in the connected app after a send that failed or that you cancelled, so look there ahead of any second attempt. For an upload that doesn't finish on a phone, leave Claude in view with the display awake until the upload is complete. Both tips concern file transfers with connectors, Claude's beta feature for sending files to apps and saving files from them.